**Q: I assume I need to know a drug's or company's name before Maven Bio can find anything for me. Correct?**

That assumption is mistaken. The Maven Bio connector, a life sciences data plugin in the Claude marketplace, supports what its listing calls discovery by criteria, where the user describes the kind of thing wanted and supplies no name. The listing offers two example queries: "Phase 3 KRAS G12C inhibitors" and "public oncology companies with late-stage pipelines." The first looks for drugs by phase and target, and the second looks for companies by their characteristics. Neither one names a specific product or company.